Porting refusal-retry code for Claude to a platform without workspaces raises the question of what the fallback credit token (beta) is bound to, and the answer is the caller identity. This describes Claude Models on Google Cloud (Google managed) and Amazon Bedrock. The ported code also needs a look at its beta headers, because those same two platforms answer with a 400 error to a request that includes `server-side-fallback-2026-07-01`.